**Debugging a tool call from the gateway's logs**

A tool call to a recipe app's ingredient database returns odd results. The developer knows that the company's forward proxy decrypts all traffic from the Claude Enterprise MCP tunnel, so he asks the network team to pull the request and response bodies from its logs. They find no readable MCP messages.

That outcome is expected. TLS inspection doesn't let a forward proxy read MCP requests or responses. They travel inside the inspected connection in a second TLS session, which runs between Anthropic and `mcp-proxy`, the tunnel stack's own proxy. The forward proxy opens only the outer connection, so he has to look for the payloads somewhere else.

Inspection of all connections still exposes other things. The proxy can read the setup token, the connect token and the tunnel hostnames, so the setup token should be revoked after setup.